January 8, 2026 is the effective date on which Model Context Protocol (MCP) servers lacking Protected Resource Metadata (PRM) lost one way of having their OAuth authorization server metadata found by Claude.ai. For such servers, Claude.ai stopped trying path-aware discovery. The change is typed as a deprecation and titled "Removal of path-aware `auth_server_metadata` discovery fallback when PRM is unavailable". It appears as a draft announcement in Anthropic's GitHub repository anthropics/claude-ai-mcp.